Upload plugin is the option on the Claude plugins page (claude.ai/customize/plugins) for adding a plugin that you have as a file. Select Add (or New), then Upload plugin, choose a `.zip` or `.plugin` file, and select Upload. The plugin then appears in your list of plugins. A zip may contain the plugin folder itself or just its contents, provided the archive holds one `.claude-plugin/plugin.json`. Upload only from sources you trust, since Anthropic's directory checks don't cover uploads. On Team and Enterprise plans, ask an Owner if the option is missing.